A bride has sent a florist named Amara a string of Instagram messages about her bouquet, and they all land in GoHighLevel. Amara wants a reply that takes the whole exchange into account, and she wants to read it before it goes out.

`reply-in-conversation`, a skill in MakeBox's Conversations & SMS for GoHighLevel plugin for Claude, does this. It writes an answer inside one GoHighLevel conversation, using the whole thread. The answer can go by SMS, email, WhatsApp, Instagram, Facebook or live chat. Sending happens only after approval, so the draft waits until Amara agrees to it. She can ask Claude to answer the bride on Instagram, check the wording, and approve it for sending.